**Q: I figured Claude would pick up on our Slack channel's style by itself, but its replies are still too long. Won't it catch on eventually?**

Claude Tag adapts to instructions, but it won't guess that you want it to. Tell it how to behave in the channel and ask it to remember. For less noise:

```text
@Claude remember for this channel: keep replies to three sentences unless someone asks for detail.
```

The same approach works when you want more structure:

```text
@Claude remember for this channel: always format reports as a table, and ask before posting anything longer than a screen.
```

To verify what stuck, ask Claude what it remembers about the channel.